**What you override in `BetaAbstractBrowserToolset20260801`**

`BetaAbstractBrowserToolset20260801` defines the members, meaning the browser actions, of the beta browser toolset in the Python and TypeScript SDKs. Your driver subclasses it and overrides just the members that your browser supports. Every member is passed the call context and a typed input object, for instance `BetaBrowserNavigateInput`. Those input types are imported like this:

```python
from anthropic.types.beta import BetaBrowserNavigateInput
```

```typescript
import type { BetaBrowserNavigateInput } from "@anthropic-ai/sdk/resources/beta";
```